**Q: I'd love to try the OpenShell sandbox demo for Claude Managed Agents on my Mac. Someone told me it needs Apple silicon. Is that true, and is there anything else to set?**

It's true. On macOS, the NVIDIA OpenShell quickstart in anthropics/claude-quickstarts needs Apple silicon. It also needs Docker Desktop with two settings in a particular state: host networking must be on, and Enhanced Container Isolation must be off. The general host requirements apply as well, namely Docker 28 or later, `jq` 1.6 or later, the `ant` CLI 2.0 or later, and a login shown by `ant auth status`. If anything else about your machine is in doubt, the walkthrough refers you to OpenShell's support matrix.